**Getting Cowork events into Splunk, Datadog, or several tools together**

A team might want Claude Cowork activity in Splunk or Cribl (SIEM platforms), Elasticsearch or Loki (log aggregation), ClickHouse (a columnar store), or Honeycomb or Datadog (observability platforms). It might also want the same events in more than one of them simultaneously, which is arranged in the collector's configuration. All of these are reachable on Team and Enterprise plans because Cowork's OpenTelemetry export is compatible with any standard OTel collector.